Input and answer share the same space in a Claude API request. If an app let the input fill all the tokens a model can take, nothing would be left for Claude's reply. That ceiling on tokens per request, answer included, is called the context window. When you check requests with `client.messages.count_tokens()` against a limit you set, place the limit under the model's context window by enough to hold the answer. The models overview page lists the window for each model.